The "No drop" answer to "How much can quality drop?" in `/claude-api latency-optimize` tests every change that fits and keeps only those that score at least as well as the Claude application's current setup on the project's eval. Normal run-to-run noise is allowed for in that comparison. A project without an eval cannot have its quality checked at all, so the question is skipped and results are labeled "quality not checked".